Dmitri, a data engineer, opens the Claude Desktop app on his laptop and connects to the team's shared analytics server to work on code there. He notices that the model rules in these sessions don't match the policy file that IT placed on his laptop.

He is using an SSH session, which the Desktop app's Code tab hosts alongside its other Claude Code sessions. An SSH session runs on the remote host, so it reads that host's managed settings file. An administrator who wants the `availableModels` allowlist, the setting that restricts selectable models, to apply there by file should deploy the file on the analytics server.

One exception changes the outcome: the host's file is read unless a higher-ranked source takes priority. Server-managed settings, delivered from the admin console, are one such source. If the server's file seems ignored, IT should check for a higher-ranked source first.